Every call Tomás makes to `POST /v1/organizations/claude_code/managed_settings/configuration` comes back `404`. He is a platform engineer at a games studio, and he has checked the path for typos three times.

The path is probably fine. It belongs to the Claude Code Managed Settings API, which is in beta and available to Claude Enterprise organizations only. Two things produce a `404` here: a request without the beta header, and an organization that is not enabled for this beta. Every request must carry the header:

```bash
curl https://api.anthropic.com/v1/organizations/claude_code/managed_settings/configuration \
    -H 'Content-Type: application/json' \
    -H 'anthropic-version: 2026-10-21' \
    -H 'anthropic-beta: ce-claude-code-managed-settings-2026-10-06' \
    -H "Authorization: Bearer $ANTHROPIC_API_KEY" \
    -d '{}'
```

If the header is present and the `404` persists, Tomás should check that his organization is on Claude Enterprise and enabled for the beta. The key must be an organization-level Admin API key with the `write:claude_code_managed_settings` scope.